**Q: When I submit a BigQuery query job asynchronously, `dryRun` and `labels` go inside the `query` block with everything else, don't they?**

No, they sit one level up. For `jobs.insert`, BigQuery's asynchronous submit method, the bigquery-api skill in Anthropic's claude-tag-plugins repository places `dryRun`, `labels` and `jobTimeoutMs` directly in `configuration`. The nested `configuration.query` object holds `query`, `useLegacySql`, `parameterMode`, `queryParameters`, `destinationTable`, `createDisposition`, `writeDisposition`, `priority`, `allowLargeResults`, `maximumBytesBilled` and `defaultDataset`. A shortened example shows the nesting:

```json
{
  "configuration": {
    "query": {
      "query": "SELECT ...",
      "useLegacySql": false,
      "priority": "INTERACTIVE"
    },
    "dryRun": false,
    "labels": {"team": "data"},
    "jobTimeoutMs": "600000"
  }
}
```